A portfolio operations analyst with little coding background wants to adjust the wording of a shortcut in one of Anthropic's financial services plugins. She expects to need a compile step before she can try the result.

The development workflow in the CLAUDE.md of anthropics/financial-services is shorter than that: edit the markdown files directly, and the changes take effect immediately. Slash commands are markdown files matching `commands/*.md`, so she opens the file, changes the text and tests the command with this syntax:

```
/plugin:command-name
```

Skills, the `skills/*/SKILL.md` files of task knowledge and workflows, are invoked automatically when their trigger conditions match. If she changes a skill, she edits it in `vertical-plugins/` and runs `python3 scripts/sync-agent-skills.py` to update the agent bundles. Before committing, she runs `python3 scripts/check.py`.